To let an agent post volunteer shifts in Slack, a food bank's developer began writing wrapper functions around Slack. The agent also has to ask the food bank's own inventory app how many boxes remain.

Claude Managed Agents treats these needs differently. A third-party service such as Slack, GitHub or Linear is reached through an MCP server declared on the agent, so the Slack wrappers can go. Each MCP server implies a credential at session kickoff (Linear MCP, for instance, requires a Linear API token), stored in a vault with `vaults.credentials.create()`. Under `limited` networking, set `allow_mcp_servers: true` or list every MCP server domain in `allowed_hosts`; otherwise session creation fails with a 400.

The inventory lookup is the case for a custom tool, defined by a name, description and input schema, because the developer's own app answers those calls with its handler code.